Word count adherence reached 100% in a summarization test that Anthropic reported on October 14, 2024. Claude (Anthropic gave no model version for this test) was given ten Wikipedia articles and told to keep each summary inside a specific word count range. The 100% figure was measured once the prompt had been refined by the prompt improver, a feature of the Anthropic Console.